Starting an AWS account's link from the AWS side, with instructions from the Anthropic account team, is sometimes the required route. The usual starting point is the Verification Portal, where platforms link accounts whose Amazon Bedrock requests to Claude carry user profile IDs identifying end customers. The AWS-first route applies whenever the platform wants zero data retention (ZDR) or Enterprise Frontier Safeguards for the account.